**Does `max_tokens` cover only the visible answer on Claude Haiku 5.5?**

*I assumed reasoning had its own allowance, so I size the limit to fit a one-line reply.*

That assumption will cost you replies. On Claude Haiku 5.5, thinking counts toward `max_tokens`, and adaptive thinking is on unless you disable it. When the limit is small, the request can end before the model has written any text, with:

```json
"stop_reason": "max_tokens"
```

There are two fixes. Raise `max_tokens` so that it leaves room for thinking as well as the answer, or choose a lower level in `output_config.effort` so that Claude Haiku 5.5 thinks less. Plan for this even if your requests never set the `thinking` field.